Natural language queries, faster onboarding, and a dependable base for intelligent agents grounded in authoritative Autodesk product documentation are the outcomes that one Claude marketplace listing attributes to its MCP server. The listing ties these outcomes to the server's read-only access to Autodesk help content. It belongs to the Autodesk Product Help plugin, and the server in question is the Autodesk Product Help MCP Server.